Gate A of the k12-check-for-understanding skill, in Anthropic's anthropics/k12-teacher-skills repository, tests whether a multiple-choice item has exactly one defensible answer. Claude takes every choice in turn, including the distractors (the intended wrong answers), and writes one line giving the strongest case that the choice is correct, drawing only on the stem (the question text) and its figure. It then counts the choices whose case survives. The lines go in the scratch file `/tmp/verify_notes.md`, not in `$OUTPUT_DIR`. Writing "Wrong because it isn't the key" means the gate has failed silently.